**Do other Admin API calls use up plugin capacity?**

They do not. A Claude Enterprise organization that runs other Admin API automation has those calls measured against different limits than its plugin calls. What does share an allowance is every key in the organization making plugin requests: together they get 60 writes and 300 reads each minute. These two figures are the write and read rate limits of the Plugins API.